**I inherited a Claude Enterprise script that calls four report URLs under `/v1/organizations/analytics/`. Which ones are current?**

If the four are `usage_report`, `cost_report`, `user_usage_report` and `user_cost_report`, they are the report endpoints of the Claude Enterprise Analytics API, and all four are legacy. They remain supported, so the script you inherited keeps working. The newer counterparts are the two endpoints of the Usage and Cost Analytics API, which is in beta: `/analytics/usage` (full path `/v1/organizations/analytics/usage`) reports token and request counts, and `/analytics/cost` (`/v1/organizations/analytics/cost`) reports cost. Direct HTTP calls to those two need the `anthropic-beta: analytics-usage-cost-2026-08-24` header on every request.